**What external ID do the EFS bucket roles expect?**

*Is the external ID in the Enterprise Frontier Safeguards trust policies just the organization ID?*

It's a prefixed string with two possible forms. The IAM roles in the CloudFormation template for an Enterprise Frontier Safeguards (EFS) customer-held Amazon S3 bucket check `sts:ExternalId`, a value that must match before `sts:AssumeRole` is allowed. When a user profile ID is supplied, the required value is `anthropic-efs:${OrganizationId}:${UserProfileId}`. Without one, it is `anthropic-efs:${OrganizationId}`.

The template picks between the two with the `HasUserProfileId` condition:

```yaml
sts:ExternalId: {"Fn::If": [HasUserProfileId, {"Fn::Sub": "anthropic-efs:${OrganizationId}:${UserProfileId}"}, {"Fn::Sub": "anthropic-efs:${OrganizationId}"}]}
```

All seven roles in the template use this same expression in their trust policies.